"It's on AWS" was the whole brief for a theater ticketing agent that must keep helping box office staff during slow seat-map rebuilds. The developer plans to use async tools on the Messages API (answer the call with `status: "running"`, send the outcome later), and finds three AWS offerings with different model lists.

All three list Claude Fable 5 and 5.1, Claude Opus 4.8, 5 and 5.5, Claude Sonnet 5 and 5.5, and Claude Haiku 5.5. Beyond those eight:

- **Amazon Bedrock, 10 models:** adds Claude Mythos 5 and 5.1.
- **Claude Platform on AWS, 11 models:** adds Claude Fable 5.2, Claude Opus 5.6 and Claude Sonnet 5.6.
- **Amazon Bedrock (bedrock-runtime), 13 models:** adds Claude Fable 5.2, Claude Mythos 5.1 and 5.2, Claude Opus 5.6 and Claude Sonnet 5.6.

On bedrock-runtime, support is through InvokeModel only (not Converse) and isn't available in AWS GovCloud.